Message threads, which keep a Messages API conversation on the server so that later requests send only new messages, were offered on four platforms at their beta launch on November 2, 2026:

- the Claude API
- Claude Platform on AWS
- Claude Models on Google Cloud (Anthropic managed)
- Claude in Microsoft Foundry

The beta header for the feature was `message-threads-2026-08-12`.